A board-game companion app has moved its agents to Claude Sonnet 5, and the lead developer keeps a spreadsheet of which Claude Platform features accept which models. One cell is blank: whether Dreams, which the team wants to trial, would force them onto a different model.

It would not. On July 10, 2026, Dreams added support for Claude Fable 5 and Claude Sonnet 5 (`claude-sonnet-5`), so the team could try it with the model it already used. Claude Opus 5 joined later, on August 1, 2026.

The spreadsheet should record two details. Dreams was a research preview in both of those releases. Its model support also arrived model by model on separate dates, so each model needs its own check against the supported list.